**I'm new to Claude Code. Is there a setting I need to switch on to get prompt caching?**

No setup is needed. Claude Code manages prompt caching (the reuse of content the API has already processed) on your behalf, and it stays active unless you disable it. Learning how it works still pays off, because certain actions invalidate the cache, switching models being one example. After such an action, the next response arrives more slowly and costs more while the cache is rebuilt. If you know which actions carry that price, you can avoid most of them in the middle of a task.